**Nested keys in an exported Linux configuration**

Claude Desktop on Linux disregards all nested settings, even the connection, when someone adds a key at the top level of a configuration exported from its in-app window. A `$schemaVersion` key in `/etc/claude-desktop/managed-settings.json` marks such an export. Keys go in nested positions instead, reusing an object that already exists. Holding updates (`disableAutoUpdates`) is written as `autoUpdate.disabled`, and SSH hosts with a corporate launcher need `workspace.claudeCodeProcessWrapperEnabled`. The key for a preinstalled remote server and Claude Code belongs under `codeSurface`:

```json
{ "codeSurface": { "sshHostProgramsPreinstalled": true } }
```

Its full path is `codeSurface.sshHostProgramsPreinstalled`.